**What does Claude for Manufacturing's `ncr-writeup` skill actually search when it checks for repeat defects?**

It directs a search of prior nonconformance reports (NCRs) and closed CAPAs (corrective and preventive actions) in the plant's quality document library. This skill from Anthropic's plugin lays out four searches, each meant to find something different:

- **Same part number** shows whether this part has done this before.
- **Same defect on any part** finds a process problem appearing under a different part number.
- **Same process, operation or cell** finds a machine or a setup that keeps producing the defect.
- **Same supplier or material lot** gives the signal that routes into the plugin's Chain 5.

The skill has this search run automatically when the NCR is written.